In a forwarded email thread, the newest message is not necessarily the one that states what the customer needs; the requirement may sit several messages down. Claude is therefore directed to go through the whole thread, give recency no automatic authority, and record for every field which message supplied it. That is how the customer-inquiry-intake skill in the Claude for Manufacturing plugin handles a request for quotation sent as a thread.